**Q: I run ads on TikTok and I've just started using Claude. Is there anything that lets the two work together?**

Yes. TikTok for Business is a plugin listed in the Claude marketplace, and its stated purpose is to "Create, manage, and analyze advertising campaigns on TikTok." The listing, at claude.com/marketplace/plugins/tiktok-for-business, has an "Add to Claude" link. Behind the plugin is the TikTok for Business MCP Server, built on the Model Context Protocol (MCP), which the listing says connects Claude directly to the TikTok Ads platform. The listing names 24 tools, among them `report_integrated_get` and `smart_plus_ad_create`.